**Meeting prep, risk severity and reply templates in a legal plugin**

Preparing for a meeting, collecting its context and following up on action items are handled in Anthropic's Legal Productivity Plugin by the `meeting-briefing` skill. Judging how severe a legal risk is, assigning it a classification level and knowing the criteria for escalating it come under `legal-risk-assessment`. Managing reply templates, organizing response categories and applying escalation triggers are the work of the skill named `canned-responses`.